**The custom GitHub App token in Claude Code Action**

The token generated from a custom GitHub App for the Claude Code Action carries exactly the permissions configured on that app and nothing more. The setup guide in anthropics/claude-code-action (`docs/setup.md`) lists this among its important notes, alongside a requirement on the app itself: it must have read/write permissions for Issues, Pull Requests and Contents. A custom GitHub App here means one you create yourself instead of installing the official Claude app.